# Decision Guide: Which Memory Tool Command Changes What

The memory tool in the Claude Platform's beta Messages API has five commands that write, edit, rename or remove something. The right one depends on what is changing and how the target is identified.

**A new file is needed.** The `create` command (`BetaMemoryTool20250818CreateCommand`) fits. It carries `file_text`, the content to write, and `path`, the location where the file should be created.

**Known text in a file must change.** The `str_replace` command (`BetaMemoryTool20250818StrReplaceCommand`) finds its target by content. The text to search for and replace goes in `old_str`, the text to replace it with goes in `new_str`, and the file is named in `path`.

**Text must be added at a position.** The `insert` command (`BetaMemoryTool20250818InsertCommand`) finds its target by line number. It takes `path`, `insert_text` and `insert_line`. The minimum for `insert_line` is 1, so 0 is out of range.

```json
{"command": "insert", "path": "notes/todo.txt", "insert_line": 2, "insert_text": "Review draft\n"}
```

**Only the path should change.** The `rename` command (`BetaMemoryTool20250818RenameCommand`) has no `path` field. It takes the current location as `old_path` and the new one as `new_path`.

**The item should be removed.** The `delete` command (`BetaMemoryTool20250818DeleteCommand`) takes a `path` to the item being deleted.

The kind of target also narrows the choice. `create`, `str_replace` and `insert` are defined in terms of files, while `rename` and `delete` accept either a file or a directory.